Roles are the cloud resources that give Anthropic access to your Amazon S3 bucket in Enterprise Frontier Safeguards (EFS, beta) customer-owned storage. You create them in your own cloud account, as the third step of the setup. The first step is to update your cloud organization's policies so that they allow access from select external accounts. The second is to create the bucket and its encryption key. With the roles in place, you connect the bucket in the Claude Console and test the setup.